An online bookstore edits its recommendation assistant's prompt often. The developer wants staging to pick up each edit at once, while production stays on the configuration that was last tested. His workaround is to maintain two duplicate copies by hand.

Claude Managed Agents (beta) handles this when a session is created. An agent is a saved, versioned configuration, and the `agent` parameter of `client.beta.sessions.create` (Python and TypeScript) accepts three forms.

A bare string uses the latest version, which suits staging:

```python
agent="agent_abc123"
```

A pinned reference names a specific version, which suits production:

```python
agent={"type": "agent", "id": "agent_abc123", "version": 3}
```

The third form is an object with `type` set to `"agent_with_overrides"`, which replaces selected fields for that session only. With the first two forms, one agent serves both stages.